Rosa, a project coordinator, hadn't seen a sign-in prompt in Claude Desktop on 3P for weeks. One morning the app asked her to sign in again, and she messaged IT to ask whether something was broken.

The prompt is expected behavior. Her company signs in through the OS identity broker, the Microsoft sign-in component supplied by Windows or macOS. The broker holds her credential and normally renews it silently from the device's primary refresh token, which is why she had seen nothing. When it can no longer renew silently, Claude Desktop prompts the user to sign in again.

Two example causes give the technician a starting point: the device fell out of compliance, or the user's sessions were revoked in Entra. With brokered sign-in the app stores only a reference to the account, so it has no refresh token of its own.